Before anyone writes wrapper code to reach a plant system, there may be nothing to build: the vendor has often released an MCP server already, without telling customers. Spotting that and guiding an admin through enabling it outweighs a week of wrapper code, according to `custom-connector`, a skill in the Claude for Manufacturing plugin. It makes this its first check, on the view that "The most common good outcome is the one most likely to be missed."